Each guest message to a hotel concierge bot goes out with the same opening text. Small inns send a 300-token welcome note, while resorts send a 6,000-token property guide. The developer is tired of paying full input price for text that never changes.

Prompt caching covers this on Claude Sonnet 5.5, which bills cache writes and cache reads at their own rates. The minimum cacheable prompt length is 512 tokens, so the resort guide qualifies and a 300-token prompt does not.

Per million tokens, against a base input price of $2:

- 5-minute cache write: $2.50
- 1-hour cache write: $4
- cache read: $0.10

Writing the guide to the cache costs more than ordinary input, and reading it back costs a twentieth as much. The $0.10 figure is the rate for Claude Sonnet 5.5, as cache read prices differ by model.